A person watching an agent work can follow its reasoning more directly when the inputs are short enough to open and read, here in a couple of minutes, but an input also has to leave a genuine problem to figure out. Anthropic's claude-cookbooks repository deliberately aims between those two limits with the sample input files, called fixtures, that its Claude Managed Agents notebooks use. They are kept in `managed_agents/example_data/`.